Omar wants `@Claude` to check the error tracker from his team's Slack channel. His plan is to paste the tracker's API key into the thread, or to have it stored as an environment variable, as he does on his laptop.

Claude Tag, Anthropic's hosted Slack app, handles credentials through connections. An admin gives Claude a connection to each of the organization's tools, and the connection holds that service's credentials. A component called Agent Proxy attaches the credentials at the network boundary, outside the sandbox where the session runs. Omar should ask an admin to add a connection for the error tracker, a change that applies to every session in the channel. An environment variable is the wrong place for the key, because those values are readable in every session on the environment.